Ultracode in Claude Code can be controlled in two places, depending on how long the choice should last. For a choice that persists, use the `ultracode` key in settings. For the session at hand, use the `/effort` command: passing `ultracode` or `ultracode on` enables it, and passing `ultracode off` disables it. Versions before v2.1.284 do not accept the `on` and `off` arguments.

```
/effort ultracode
```